**Model additions in the Anthropic TypeScript SDK, April to July 2026**

Each of these Anthropic TypeScript SDK releases added support for one or more Claude models:

| SDK version | Date | Model IDs added |
|---|---|---|
| 0.90.0 | 2026-04-16 | `claude-opus-4-7` |
| 0.100.0 | 2026-05-28 | `claude-opus-4-8` |
| 0.103.0 | 2026-06-09 | `claude-mythos-5`, `claude-fable-5` |
| 0.108.0 | 2026-06-30 | `claude-sonnet-5` |
| 0.115.0 | 2026-07-24 | `claude-opus-5` |

Version 0.89.0, released on 2026-04-14, went the other way and marked Sonnet and Opus 4 as deprecated.